An internal PHP dashboard at a furniture retailer shows Claude usage, spending caps and staff roles. Its author, Samuel, was told to move off pre-release interfaces wherever a stable one exists.

Version 1.4.0 of the Anthropic PHP SDK, released on 2026-11-02, is his target. It added generally available (GA) methods for analytics, spend limits and RBAC, which stands for role-based access control. After upgrading, Samuel can point those three parts of the dashboard at the GA methods.

Two further additions in 1.4.0 are worth handling while he is in the code. External Keys and Workspaces gained `user_profile_id`, which the dashboard can display. Session errors gained two types, `tool_use_limit_reached_error` and `compaction_limit_reached_error`, so any code of his that switches on a session error's type should recognize both values.